**Starting from the current state**

"Start from the current state" is a prompting technique for controls documentation in Claude Cowork. The prompt opens with a line such as "Here's how this process actually runs," which anchors Claude's drafts in operational reality and not in last year's narrative. As a result, the risk and control matrix that Claude builds matches what auditors will walk.